"The pipeline can sign in as an admin now, so what does it do with that?" asks a developer at a craft-brewery inventory app. The team has two automation jobs, one in Python and one that is a shell script using curl.

They have reached the last step of bootstrapping a workload to manage Workload Identity Federation (WIF) on Claude Platform. A person has created the `org:admin` federation rule in the Claude Console, which automation cannot do for itself, and the identity-token exchange is set up. From here the workload manages federation issuers (registered OIDC providers) and workspace-scoped federation rules through the Admin API.

The credential differs by tool. A workload on an SDK or the `ant` CLI uses its configured federated client, which performs the exchange. The curl script exchanges its JWT itself and keeps the minted `org:admin` token in `ANTHROPIC_AUTH_TOKEN`. A federated token acts as a service account and cannot perform every WIF operation.